**On an older Claude Code build for Windows, my `CLAUDE_ENV_FILE` seemed to do nothing at all. Was that a real bug?**

Yes. On Windows, `CLAUDE_ENV_FILE` and SessionStart hook environment files were previously a no-op, meaning they had no effect. Claude Code 2.1.111 made them apply.

Two Windows path fixes for permissions arrived in that version too. Permission rules with drive-letter paths became correctly root-anchored, and paths that differ only in the case of the drive letter began to be recognized as the same path.